Feedback on Claude Cowork, Anthropic's feature for multi-step agentic tasks, takes a different route depending on the plan. Users on Free, Pro, Max, and Ultra plans share it with the feedback button in the app. Users on Team and Enterprise plans don't see that button, and should send suggestions to their organization admin or their Anthropic Contact. Anthropic is iterating on Cowork based on feedback.